Halfway through a request, a theater's stage manager remembers that the matinee was moved and types it into the crew-scheduling app. At that moment Claude has asked for a transit authority's web page and for the app's `crew_roster` function. The developer is tempted to slip the note into the outgoing message beside the roster data.

The Claude API does not allow that. In a turn that mixes a server tool like `web_fetch`, which the API runs, with a client tool that the app runs, the follow-up user message must hold only `tool_result` blocks. Text after them produces a 400 for the unresolved fetch, and text before them produces the client tool error about missing results.

The app should hold the note, send the roster result alone, and let the turn complete. The matinee change then goes to Claude as a separate user message.